**Is Claude Team any use to a HIPAA-covered nonprofit?**

*We're a community clinic and already bought Claude Team seats. Now I hear patient data can't go in. Did we waste the money, or is there still work we can do with it?*

Plenty of work remains. On the Team plan, an organization covered by HIPAA should keep protected health information (PHI) out of Claude entirely and use it for everything else: grant writing, board reports, policies and de-identified program summaries.

PHI needs a Business Associate Agreement with Anthropic, which comes with the HIPAA-ready configuration on Enterprise plans and isn't offered on Team. If PHI is central to the work your clinic wants help with, contact Anthropic's sales team about Enterprise.